Marisol, a training coordinator, has a wrist injury and works without a mouse. She has a Claude Slides deck open beside her conversation and wants to leave a note on it, but her focus is deep inside a slide. The control she needs is the "Comment" button in the header of the artifact panel, the panel that holds the deck beside the chat.

From inside the deck, she presses Escape until focus reaches the artifact panel, then presses Tab until she lands on "Comment." The same route works for a Claude Design design. The button is an icon, and when the artifact has open comments its label includes how many, for example "3 open comments." In Safari, Tab can skip buttons and links; Option+Tab is the fix. Claude Docs documents use their own comment shortcut instead.